An attacker has far less ability to hijack an agentic system when only trusted personnel and trusted resources are able to interact with it. Anthropic's Zero Trust for AI Agents guide gives this as the reason to restrict who or what can reach an agent. The guide acknowledges that the method comes from traditional security, yet calls it one of the most effective mitigations for prompt injection, under the heading of limiting attack surfaces.